**My logs just say `APIConnectionException`, which tells me nothing. Can I dig out the real cause?**

Yes, by calling `getPrevious()` on it. In the Anthropic PHP SDK, that method on `Anthropic\Core\Exceptions\APIConnectionException` is how you see why a connection to the Claude API failed or timed out. It returns the underlying exception, or `null` if there isn't one, so your logging code has to allow for both results:

```php
use Anthropic\Core\Exceptions\APIConnectionException;
use Anthropic\Messages\Model;

try {
    $message = $client->messages->create(
        maxTokens: 1024,
        messages: [['role' => 'user', 'content' => 'Hello, Claude']],
        model: Model::CLAUDE_OPUS_5_6,
    );
} catch (APIConnectionException $e) {
    $cause = $e->getPrevious();
    error_log($cause?->getMessage() ?? 'no underlying exception');
}
```

The nullsafe operator keeps the handler from failing when no underlying exception exists.